**Q: When does a coordinator with several specialist agents make sense in Claude Managed Agents?**

The multi-agent coordinator pattern fits a task in which each step draws on a different source and calls for a different kind of judgment. One coordinator agent sequences specialist subagents, and each subagent handles one of those steps.

The Claude Cookbook's example is a sales proposal for Northstar, a fictional workflow-automation vendor. Learning what the prospect's segment typically prioritizes takes web research. Choosing two relevant case studies takes reading and comparing a library of customer stories. Modeling the price takes an internal rules sheet and a seat count. A separate specialist covers each of the three, and the coordinator writes the document. The `multiagent` config behind this pattern belongs to the Managed Agents beta.